Ravi's platform team keeps its code on GitLab rather than GitHub. He has watched another department ask Claude about their repositories in Slack and wants to know what his own team can expect.

Claude Tag supports GitLab through a different route. An admin connects GitLab with an access token, and Claude then works through the GitLab API. With that connection it reads projects, manages issues, and comments on merge requests. Ravi's team could, for instance, have Claude read a project, update an issue, or leave a comment on a merge request.

The difference to plan around is cloning. The GitHub connection is what lets Claude clone a repository, while GitLab access goes through API calls. Ravi asks his admin to set up the access token, then posts `@Claude what can you access from this channel?` to check the channel's connections.